Half of a dashboard spills onto the screen as raw text. Its author is evaluating a tutor for beginner web-development students, and one model answer contains `</script>`, which closed the block holding his embedded results.

The Claude API eval and hillclimb workflow sets two rules for a custom page (one built in addition to `report.html`) that embeds data as JSON in a `<script>` block. The build script writes `<` as `\u003c`, and the page renders values with `textContent`, never `innerHTML`.

```js
// build script
const json = JSON.stringify(rows).replace(/</g, "\\u003c");

// in the page
cell.textContent = row.answer;
```

The first step keeps the embedded data from ending the block, and the character is restored when the JSON is parsed. The second makes the browser show the restored tags as text instead of treating them as markup.